**Documented for all models, rejected by some deployments**

A request that works on a newer Claude model may fail with a 400 when it goes to Claude Haiku 4.5, Claude Sonnet 4.0 or 4.5, or Claude Opus 4.5 or 4.6 on Amazon Bedrock. One field worth checking is `eager_input_streaming`, which those older deployments have refused even though the docs list it for every model on Bedrock. The field belongs to fine-grained tool streaming, a GA (generally available) feature on Bedrock, Vertex AI, Microsoft Foundry, Claude Platform on AWS and the Claude API.